**Q: I set Telemetry attribute length limit expecting it to truncate everything Claude Code exports, prompts included. Is that how it works?**

No, prompts are one of the exceptions. In Claude Code 2.1.339 and later, **Telemetry attribute length limit** (Enterprise Admin Console, **Organization settings > Desktop 3P**, **Telemetry & updates** page) sets the content length limit for the OpenTelemetry data sent to your collector. Its value replaces a limit that the developer or the computer sets.

While the field is set, prompts, `tool_parameters`, and tool errors have no length limit, even if the computer sets one. Setting the field therefore removes a limit that the computer had placed on those three kinds of data. Claude Code versions earlier than 2.1.339 ignore the field.